A property-management tool accepts two kinds of attachments from landlords: PNG photos of apartments and PDF leases. Its developer expects to write two separate code paths for pointing Claude at them. Very little actually differs. After upload through the Claude Files API, every file has a `file_id`, and a Messages API content block references it with the same source object, `{"type": "file", "file_id": ...}`. Only the outer `type` of the block changes: `"image"` for an image such as a PNG, and `"document"` for a PDF or text document.

One Python helper covers both cases:

```python
def file_block(block_type, file_id):
    return {"type": block_type, "source": {"type": "file", "file_id": file_id}}
```

Call it with `"image"` for a photo's ID and `"document"` for a lease's ID, then put the block in the `content` list sent to `client.messages.create`. The uploads use `client.files` in Python SDK 0.124.0 or later, with no beta header. Amazon Bedrock and Google Vertex AI do not offer the Files API.